A blind web developer uses Claude Code with a screen reader. When Claude asks permission to run a command, she often wants to add a short comment to her answer, such as "use the staging database". Her habit was to answer the prompt first and send the comment afterwards as a separate message.

Screen reader mode now lets her attach the comment to the answer itself. Claude Code 2.1.348, released December 15, 2026, added a note field to permission prompts in screen reader mode. A permission prompt is the question Claude Code shows before an action that needs approval.

The order of steps matters:

1. Select an option in the permission prompt.
2. Press Tab to reach the note field.

She then types her note there. Running `claude --version` shows whether her install is recent enough.